A data analyst named Tomás launches a long test of his document search and sees nothing useful until it ends, so he keeps interrupting it to check whether the scores look sane. The retrieval evaluation in the Claude Cookbook guide "Retrieval augmented generation" (July 2, 2024), written in Python, shows a better habit. After every 10 items it prints the running averages of precision, recall and Mean Reciprocal Rank (MRR). The recorded Level 3 run, which used summary indexing plus re-ranking with Claude, printed this line partway through:

```
Processed 60/100 items. Current Avg Precision: 0.4444, Avg Recall: 0.7194, Avg MRR: 0.8889
```

These are interim figures. The same run showed an MRR of 1.0000 after 10 items and finished at 0.8650 after 100, so Tomás should report only the final line.